**Annotated listing: an `ask` helper for Claude Opus 5.6 in Go**

The helper below uses the Anthropic Go SDK to send one question, print the text of the reply, and explain a failure.

```go
var client = anthropic.NewClient(option.WithMaxRetries(1)) // (a)

func ask(ctx context.Context, q string, retries int) error {
	message, err := client.Messages.New(ctx, anthropic.MessageNewParams{
		Model:     anthropic.ModelClaudeOpus5_6,
		MaxTokens: 1024,
		Messages: []anthropic.MessageParam{
			anthropic.NewUserMessage(anthropic.NewTextBlock(q)),
		},
	}, option.WithMaxRetries(retries)) // (b)
	if err != nil {
		var apierr *anthropic.Error
		if errors.As(err, &apierr) { // (c)
			fmt.Println("request ID:", apierr.RequestID) // (d)
		}
		return err
	}
	for _, block := range message.Content {
		switch variant := block.AsAny().(type) { // (e)
		case anthropic.TextBlock:
			fmt.Println(variant.Text)
		default:
			fmt.Printf("unexpected block type %T\n", variant)
		}
	}
	return nil
}
```

(a) An option given to `anthropic.NewClient` is the default for all requests. Without it, the SDK retries retryable errors twice, for three attempts altogether.

(b) The same option at the end of a call wins over the client's value for that request. Passing 0 for `retries` disables retrying.

(c) The match succeeds when the Claude API replied with a non-success status. A connection failure does not match; searching for `*url.Error` with `errors.As` finds it, possibly with a `*net.OpError` wrapped inside.

(d) The ID comes from the response headers and is useful when working with Anthropic support. A caller that logs `err.Error()` for an error status also sees the status code and any request ID.

(e) Each content block is a union, a value with several possible variants. `.AsAny()` yields the concrete variant for a type switch. It exists only on some unions; the other route is a per-variant method of the form `.AsFooVariant()`.